A freelance marketing consultant has just taken over a furniture brand's Instagram professional account. In his first week he needs a broad review of where the account stands, not a close look at any single post format.

The Instagram Insights – Automations.app plugin, listed in the Claude marketplace, includes a skill with that wide scope: instagram-insights-audit. Its listing states that it audits Instagram professional account analytics across four areas, which are reach, engagement, content performance and follower growth. That breadth sets it apart from a narrower skill in the same plugin such as instagram-carousel-performance, which evaluates carousels.

The consultant adds the plugin by choosing "Add to Claude" on its marketplace page. The audit skill is read-only, as are all nine skills in the plugin, and it runs on authorized exports of Instagram Insights or on data already available in his host.